# Worked Example: Finding the Raw Runs Behind GSE110004

A researcher wants to reanalyze GSE110004, a yeast RNA-seq study, with the nextflow-development skill from the bio-research plugin (anthropics/knowledge-work-plugins). The skill's `sra_geo_fetch.py` script fetches study information and raw FASTQ files for a GEO accession. Before downloading anything, the researcher looks the study up:

```bash
python scripts/sra_geo_fetch.py info GSE110004
```

This command answers a basic question: whether raw reads exist at all. Certain GEO datasets hold processed data only, with no raw sequencing reads. The sign to watch for is "Runs: 0" in the output, which means the dataset may not have raw data in SRA.

GSE110004 has a particular structure. It is a SuperSeries, a GEO series that contains multiple SubSeries, and the skill's GEO/SRA reference uses it as its example of that type. The script deals with SuperSeries automatically, in three steps:

1. It recognizes that the GEO ID is a SuperSeries.
2. It locates the BioProject accession linked to it, which for GSE110004 is PRJNA432544.
3. It retrieves every SRA run from that BioProject.

The researcher therefore keeps using the GEO ID and moves on to the download. Because the study has more than one data type, interactive selection is the recommended mode:

```bash
python scripts/sra_geo_fetch.py download GSE110004 -o ./fastq -i
```

The menu offers 42 paired-end RNA-Seq samples (~87.4 GB), 7 single-end RNA-Seq samples (~4.5 GB), or all 49. Option [1] selects the paired-end group.